**Should the photo and my question about it go in two separate messages?** *I'm building a plant-identification toy on the Claude Messages API and planned to send the picture first, then ask.*

One `user` message can hold both. Claude's vision support means that a request can carry images as well as text, and Claude reads both. Make the message's `content` an array of blocks instead of a string. The picture is a block with `"type": "image"`, and your question is a `text` block in the same array:

```python
messages = [{
    "role": "user",
    "content": [
        {"type": "image", "source": {"type": "url", "url": photo_url}},
        {"type": "text", "text": "What plant is in the above image?"},
    ],
}]
```

Here `photo_url` is the address of your picture. Pass the list as `messages` to `messages.create` in the Python SDK, with a model such as `claude-opus-5-6`.